**Reference: tool use system prompt sizes by Claude model**

A Claude API request that includes `tools` carries an automatically added system prompt that enables tool use. Its tokens are billed on top of the request's normal input and output tokens. The counts below assume at least one tool, and they exclude tool definitions, `tool_use` blocks and `tool_result` blocks. The columns correspond to the request's `tool_choice` setting.

| Models | `auto` or `none` | `any` or `tool` |
| --- | --- | --- |
| Claude Opus 5.6, Claude Sonnet 5.6 | 285 | |
| Claude Opus 5.5, Claude Sonnet 5.5 | 286 | |
| Claude Opus 5, Claude Haiku 5.5 | 286 | 406 |
| Claude Opus 4.8 | 290 | 410 |
| Claude Sonnet 5 | 354 | 474 |
| Claude Opus 4.7 | 675 | 804 |
| Claude Opus 4.6, Claude Sonnet 4.6 | 497 | 589 |
| Claude Opus 4.5, Claude Sonnet 4.5, Claude Haiku 4.5 | 496 | 588 |
| Claude Opus 4.1, Claude Opus 4, Claude Sonnet 4 | 313 | 315 |

Claude Opus 4.7 has the largest counts in both columns. Four of the listed models are retired with exceptions: Claude Opus 4.1 remains on Claude Models on Google Cloud (Google managed) and Bedrock, Claude Opus 4 and Claude Sonnet 4 remain on Claude Models on Google Cloud (Google managed), and Claude Sonnet 4.5 remains on Amazon Bedrock (bedrock-runtime).

When no `tools` are supplied, a tool choice of `none` adds 0 system prompt tokens. For a model missing from this table, use token counting, which also works for unlisted models and estimates a request's input tokens with its tools included.